**I like keeping history, so I normally archive old vault credentials. Fine to do that with the one my `wag` credential replaced?**

Delete it instead, because archiving can leave a secret stored. A `wag` credential is the vault credential for workload authorization grants (beta) in self-hosted Claude Managed Agents, and when it takes over from an earlier credential, the cleanup has two parts. Once nothing uses the old secret, revoke it at the place where it was issued. Also delete its credential from the vault.

This applies to the credential being replaced. The `wag` credential and its vault stay where they are.